**Briefing: the Mapbox plugin in the Claude marketplace**

*What it is.* Mapbox is a plugin listed in the Claude plugin marketplace on claude.com, at https://claude.com/marketplace/plugins/mapbox. The company Mapbox made it, so the plugin and its maker share a name. The listing credits it as "Made by Mapbox" and links to the plugin's code through a "View source" link.

*What it is for.* The listing gives the plugin's purpose as building location-aware applications with AI, meaning applications whose behavior depends on places and geographic position.

*How it is delivered.* Two kinds of component make up the plugin. The first is Mapbox skills, which are packaged instructions for particular kinds of task. The second is MCP servers, where MCP stands for Model Context Protocol, a standard for connecting an AI model to external tools. The listing's opening sentence names both: "Mapbox skills and MCP servers for building location-aware applications with AI."

*What it includes.* According to the listing, the contents fall into three groups:

1. Geospatial tools, that is, tools for working with geographic data.
2. Style management.
3. Patterns for four development targets: web, iOS, Android, and AI agent frameworks.

The third group spans browser-based applications, two mobile platforms, and frameworks used to build AI agents, so the plugin's patterns are not confined to a single platform.